To keep an unidentified holding from being guessed at or disappearing unnoticed, the advisor gets a choice whenever the security search on a portfolio analytics platform returns `ambiguous` or `none`. They can name a proxy security to stand in, or exclude the position, in which case the portfolio total visibly drops by its value. Claude is to state which path it is taking. Positions that resolve as `unique` need no such question and go ahead by CUSIP. Anthropic wrote these rules into `/pre-meeting`, part of the Claude for Financial Advisors plugin.